Analyzing how a WhatsApp Business messaging campaign performed can draw on exported data, the metrics shown on a dashboard, conversions and what the campaign cost. Automations.app includes a skill for this kind of analysis in its WhatsApp Business Skills plugin for Claude. The skill that works from exports, dashboard metrics, conversions and cost data is named `whatsapp-campaign-reporting`.